**A pairing conversation before a first backup on Docker Compose**

Two engineers are upgrading self-hosted Claude Managed Agents to release 0.20.0. Priya has done it before, and Tom has not.

**Tom:** Can I write the `pg_dump` output to a file and encrypt it afterward?

**Priya:** Pipe it instead. The dump holds the whole session history in plain text, so it goes straight into `age`, the encryption tool. Use version 1.4.0 or later. Do we have a backup key?

**Tom:** No.

**Priya:** Two commands make one. The first writes the private key, and the second derives the public key from it.

```bash
age-keygen -o cma-backup.agekey
age-keygen -y cma-backup.agekey > cma-backup.agepub
```

**Tom:** Do both files sit beside the dump?

**Priya:** The private key, `cma-backup.agekey`, is stored away from the backups, and a restore is impossible without it. The public key stays in the directory where you're working. For us that is the old Compose directory, where the backup runs:

```bash
set -o pipefail
docker compose exec -T postgres sh -c 'pg_dump -U "$POSTGRES_USER" -d "$POSTGRES_DB" -Fc' \
 | age -r "$(cat cma-backup.agepub)" -o cma_server-<old-version>.dump.age
```

**Tom:** I'll fill in the database user and name.

**Priya:** Leave those two variables exactly as written. Only `<old-version>` changes, to the number of the release we're leaving, and the resulting file name has to be unused. The `set -o pipefail` line comes first here, just as it does in the Kubernetes procedure.

**Tom:** When we stop the old stack, should I clean up with `docker compose down -v`?

**Priya:** Never add `-v`. It deletes the database. That stays true once we've moved to the new directory, because the old one and the new one control a single stack.